A computer science lecturer named Adaeze is preparing a course unit in which students build desktop interfaces with Slint. She plans to mention a Claude add-on in the handout and needs to say accurately what comes in the package.

The "What's included" part of the Slint AI Plugins listing in the Claude marketplace names two components. The first is Slint Docs, which connects to docs.slint.dev. The second is called `slint`, in lowercase, and its description says to use it when writing, editing, debugging, or reviewing `.slint` UI code, or when wiring that code to Rust, C++, JS or Python.

Adaeze's handout therefore lists exactly two items under Slint AI Plugins: Slint Docs, the connection to docs.slint.dev, and `slint`, the component for work on `.slint` files.